**Where in the stream the matching ID appears**

A team checking whether its gateway or cloud provider logs can be correlated with Claude for M365 spans needs to know where the shared identifier arrives. Responses to the add-in in Excel, PowerPoint, Word, and Outlook are streamed, and the message `id` comes early in that stream. Logs must capture it and also identify each user, or the `request_id` on an `agent.stream` OpenTelemetry span cannot be traced to a person. The event that delivers the `id` is `message_start`.